Only the model string changed when a freight company moved its container-loading planner from Claude Opus 5 to Claude Opus 5.6. The Go developer assumed that every other setting carried over, and now wants to know which dial makes Claude deliberate more on tricky loads.

The dial is `Effort` under `OutputConfig` in the Anthropic Go SDK. On Claude Opus 5.6, Claude Sonnet 5.6 and Claude Opus 5.5, thinking (Claude's internal reasoning) is always on, and `Effort` controls its depth. The default on those three models is `medium`, whereas Claude Opus 5 defaults to `high`. Because the planner never set the value, it went from `high` to `medium` with the model change.

Setting `Effort` to `high` explicitly gives the planner the level it ran at before. A token budget is no alternative: `ThinkingConfigParamOfEnabled` returns a 400 on these three models, as does `OfDisabled`.